**Am I right that with CREparser Deal Review I sign off on items myself and then export the result?**

Yes, that matches the workflow described in its Claude marketplace listing. You go through the review and approve or flag each item. After that, CREparser Deal Review gives you three export choices: a PDF report, a spreadsheet, or the highlighted source, meaning the original document with the cited passages marked. Items might come from a rent roll tied out against leases, a month-by-month check of a T12 operating statement, an offering memorandum test or a loan abstract.